Remote Control is a Claude Code feature that lets you steer a local session from your phone or a browser. Claude keeps running on your machine the entire time, and the web and mobile interfaces act as a window into that local session. Because the work stays local, your full environment remains available to Claude: the filesystem, MCP servers, tools, and project configuration. The computer has to stay on and the `claude` process has to keep running.